**Verifying a Helm tunnel install that has its own name**

Some Helm installs of a Claude Enterprise MCP tunnel carry an install name other than `mcp-tunnel`. The connection check is the same for them, with that name substituted. First view the gateway pods, then search the tunnel client's log for authentication and capacity messages. For an install named `mcp-tunnel`, the two `kubectl` commands are:

```bash
kubectl -n mcp-tunnel get pods -l app.kubernetes.io/component=gateway
kubectl -n mcp-tunnel logs -l app.kubernetes.io/component=gateway -c tunnel-client --prefix --tail=-1 |
  grep -E "relay authenticated|at capacity"
```

A `relay authenticated` match means that Anthropic accepted the connect token.